A 401 or a signature error in a Zoom Meeting SDK app on Windows has three places to look: the claims in the backend-generated signature, time skew (clocks that disagree), and a mismatch in the app credentials, meaning the Client ID and Secret. That mapping is the opening branch of the "Fast Decision Tree", step 7 of the "Meeting SDK Windows 5-Minute Preflight Runbook" in the partner-built Zoom plugin for Claude.